**Dream detail link and Memory Stores page**

The dream detail view and the **Memory Stores** page are the two Console places for inspecting a Claude Managed Agents dream, the batch job that writes a new memory store from past transcripts. According to the "Agents that remember" workshop (Code with Claude 2026), the link in the dream detail shows the changes the dream made, as a snapshotted comparison. **Memory Stores** serves a different purpose: there the user compares different output memory stores against one another, which is a live comparison.